The `pool_max_conns` key under `store` (`store.pool_max_conns`, variable `CMA_STORE__POOL_MAX_CONNS`) caps the database connections opened by the pool of one self-hosted Claude Managed Agents server. The limit is per server. Its default is `24`, its minimum is `4`, and it applies only with `store.backend: postgres`. As an integer setting, it takes plain digits with no sign, leading zero, or underscore:

```yaml
store:
  pool_max_conns: 12
```